**`limited` networking: two different symptoms of a missing allowance**

`limited` networking in a Claude Managed Agents environment reports gaps in two ways, depending on what was left out.

- **MCP servers:** if the agent declares them and the environment has neither `allow_mcp_servers: true` nor their domains in `allowed_hosts`, session creation fails with a 400 that names the blocked hosts.
- **Web tools:** if `web_search` or `web_fetch` is enabled and `allowed_hosts` lists no hosts, those tools return no page or search result.

The first gap stops the session from being created, while the second appears in the tools' output.